Added hosts hold off on one task while a wrong MCP tunnel ID is being fixed in Claude Enterprise, and take it up in a later step of deploying the corrected value. For the rest of the install, the task depends on a check of the correct tunnel's page. If the install's existing token is listed there, nothing is needed. If it's missing, an Owner supplies a new one from that page. The task is storing a new connect token.